**Dictation versus voice mode in the Claude mobile apps**

*I've used Claude on my phone for a while and always figured "dictation" and "voice mode" were two names for one thing. Aren't they?*

They are separate features. Dictation in Claude for iOS and Android changes only how you enter a prompt: your speech is converted into text, you send it as a written message, and Claude writes its reply. Voice mode is a full spoken conversation, in which you talk to Claude and Claude talks back, and it can use the tools you have connected. Choose dictation when you want to skip typing but still read the answer. Choose voice mode when you want to hear Claude respond aloud.